Claude generates a chart with code execution, the turn pauses, the client resumes it, and the chart file is no longer there. In a hand-written Claude API loop, this is what happens when the resumed turn lands in a fresh sandbox, which has none of the files written before the pause. The missing piece is a request parameter: after `stop_reason: "pause_turn"`, the resume request must carry the last `container.id` received, passed as `container`.